**Turning a build log into a written explanation**

To have Claude explain a failed build and keep the answer on disk, send the log in through a pipe and use `>` to capture the reply:

```bash
cat build-error.txt | claude -p 'concisely explain the root cause of this build error' > output.txt
```

Any data can go in the same way, provided it stays within the 10MB cap on piped input. The pattern works because Claude Code accepts stdin when it runs non-interactively, which is the mode that the `-p` (or `--print`) flag turns on.